Ingrid, a software engineer, read Anthropic's Consumer Terms of Service and Privacy Policy when she started using Claude at home. Her employer has now given her a seat on its Enterprise plan, and she assumes that those same documents describe her new account.

That assumption needs checking. Her new account is part of Claude for Work, which covers Team and Enterprise plans. The Consumer Terms of Service and Privacy Policy do not apply to use of a Claude for Work plan where Anthropic acts as the data processor.

Anthropic's Privacy Policy describes a different role: how Anthropic collects, uses and shares personal information when it acts as a data controller in providing Claude services to the organization. Ingrid's use of the account is governed by the agreement between Anthropic and her employer, and her Primary Owner, who manages the account, can give details.